**Q: How do I get started adding Claude as a login method for my product?**

Create an app in Claude Console and then follow the steps in the docs. That is the route Anthropic gives developers for supporting Sign in with Claude, the beta announced on December 16, 2026 that lets users create accounts and log in with their Claude account. Developers can offer the option for a plugin, which connects Claude to apps and tools, by adding it from the plugin's MCP server. They can also offer it on the login page of their own app or website. Setup begins with the app in Claude Console, and the docs supply the steps from there.